A customer service director does not write code. She has seen the developers down the hall ask a coding agent questions about the company's Microsoft data, and she wonders whether the add-on they use is meant only for programmers or for someone like her as well.

The Microsoft Dataverse plugin's listing in the Claude plugin marketplace names both audiences. It states the aim as "making Dataverse accessible, secure, and easy to operate for both developers and business users." Microsoft Dataverse is the data platform behind Dynamics 365 and Power Platform. The listing describes an approach in which a connected user states goals in plain English and the agent automatically picks the tool for each task. One of its example prompts, "Show me my open deals over $100K closing this quarter", is a business question containing no code.